"Submitted on behalf of a third-party: [named here]" is the marking a contributor to Anthropic's Claude for Legal project places on work that they did not originally create. It has to be conspicuous, and it goes on work sent to Anthropic, PBC separately from the contributor's own Contributions. The exact wording is given in section 7, titled Third-Party Work, of the Individual Contributor License Agreement v2.2, the file CLA.md in the anthropics/claude-for-legal GitHub repository.